Priya analyzes survey data with Claude Code and dislikes editing JSON by hand. She wants to stop sessions from resuming by themselves after her claude.ai usage limit resets. On her personal laptop she found a switch for this, but on her work machine it seems to be missing.

The switch is the **Continue automatically at usage limit** row in `/config`. It controls the `autoContinueAtUsageLimit` setting, which requires Claude Code v2.1.234 or later, and changing the row writes that key to her user settings in `~/.claude/settings.json`.

Claude Code hides the row whenever the key is set by managed settings, which an organization deploys, or by the `--settings` flag. On the work machine, Priya should check whether her organization sets the key or whether Claude Code is launched with `--settings` that include it.